# Choosing how the server logs in to HashiCorp Vault

With `secret_store.type: hashicorp_vault`, a self-hosted Claude Managed Agents server stores vault credentials in HashiCorp Vault. It must be given exactly one of three login methods.

**Pick `token_file` if another process already manages a token.** `secret_store.token_file` is the path of a file that holds a Vault token. Something else, such as Vault Agent, keeps that token current.

**Pick `kubernetes` to log in with a service account.** `secret_store.kubernetes.role` is required and names the Vault role to log in as. Bind that role to the server's service account. At each login the server presents the token at `secret_store.kubernetes.service_account_token_file`, by default `/var/run/secrets/kubernetes.io/serviceaccount/token`. Change `secret_store.kubernetes.mount_path` only if Vault mounts the method somewhere other than `kubernetes`.

**Pick `approle` to log in as an AppRole role.** Two settings are required: `secret_store.approle.role_id`, and `secret_store.approle.secret_id_file`, a path to a file that contains the role's `secret_id`. `secret_store.approle.mount_path` defaults to `approle`.

Every method shares the same base. `secret_store.address`, the `https://` URL of the Vault server, is required. So is `secret_store.prefix`, which starts each secret name that the server creates and must end with `/` for this store, as it must for `aws_secrets_manager`.

```yaml
secret_store:
  type: hashicorp_vault
  prefix: cma/
  address: https://vault.example.com
  token_file: /run/vault-agent/token
```

This minimal block uses the KV version 2 secrets engine at `secret`, the default for `secret_store.mount`. Two more settings are optional. `secret_store.namespace` names the Vault Enterprise namespace that holds both the mount and the login method. `secret_store.ca_cert_file` points to a PEM file with the certificate authority that signed Vault's certificate.